**Claude Sonnet 5.6 won't give me lists**

*Want bulleted lists from Claude Sonnet 5.6. System prompt has an old rule against lists. Getting paragraphs. What now?*

Take the rule out. Claude Sonnet 5.6 follows formatting instructions very closely, so if you want lists in its output, remove the prompt rules against them. Look for wording such as this fragment from a prompt meant to minimize Markdown:

```text
Instead of listing items with bullets or numbers, incorporate them naturally into
sentences.
```

An instruction like that steers list content into paragraphs. Check for related lines too, such as a "DO NOT use ordered lists" rule. Strict formatting prompts can suppress structure that content needs, depending on the model, and on Claude Sonnet 5.6 the remedy for missing lists is deleting those rules.